**Calling List Plugin Installation Settings without a beta header**

A Claude Enterprise organization can list a Plugin's installation settings through the Claude API with no beta header at all, provided the request carries `anthropic-version`, for example `anthropic-version: 2026-10-21`. The version header is mandatory in that case. The optional beta header it stands in for on the Plugins API's List Plugin Installation Settings endpoint is `anthropic-beta: ce-plugins-2026-09-01`, which is still accepted when sent.